All models are covered, and each of them is covered in beta: that is the availability a developer faces when calling Claude from Apple's framework. An app built on `claude-sonnet-5` has the same status as one built on `claude-opus-5-6` or `claude-haiku-5-5`. The route on the Claude API is the Messages API, also in beta for this purpose. The feature with this availability is Apple Foundation Models support, provided by the Swift package Claude for Foundation Models.